**C# SDK for Claude: which usings, which client class?**

Add the Anthropic C# SDK from NuGet, where the package is named `Anthropic`:

```bash
dotnet add package Anthropic
```

Two namespaces cover a basic request: `Anthropic` and `Anthropic.Models.Messages`. The client class is `AnthropicClient`, and you await `client.Messages.Create`. Properties are PascalCase, the model is given as `Model.ClaudeOpus5_6` for Claude Opus 5.6, and a user turn is written as a `UserMessageParam` whose `Content` holds your text.

```csharp
using Anthropic;
using Anthropic.Models.Messages;

var client = new AnthropicClient();
var message = await client.Messages.Create(new()
{
    Model = Model.ClaudeOpus5_6,
    MaxTokens = 1024,
    Messages = [new UserMessageParam { Content = "Write a two-line birthday note" }]
});
Console.WriteLine(message);
```

The final line prints the returned message object.